Planning an upgrade schedule for a Claude API application requires two facts about each model in use: where it stands in its lifecycle, and what Anthropic has committed to regarding its retirement. Claude Opus 5.6, for example, carries a commitment of not sooner than December 21, 2027. Lifecycle status and retirement commitments for every Claude model are listed on the Model deprecations page, at platform.claude.com/docs/en/about-claude/model-deprecations.